# Starter files for a project that outlasts one agent session

A coding agent that uses Claude's memory tool can treat its `/memories` directory as a recovery point. This works when the files are designed in advance rather than jotted down ad hoc, so that each fresh session resumes from whatever state the previous one recorded. The template below is for an invented library-lending app, and the file names are illustrative.

The first session, called the initializer, writes the files before any substantive work starts. It might issue this request for the progress log:

```json
{
  "command": "create",
  "path": "/memories/progress.txt",
  "file_text": "Done: nothing yet\nNext: book search\nStartup script: scripts/init.sh\n"
}
```

A second request defines the scope:

```json
{
  "command": "create",
  "path": "/memories/features.txt",
  "file_text": "[ ] book search\n[ ] checkout\n[ ] overdue list\n"
}
```

These two files hold the three ingredients of the pattern:

| Ingredient | Purpose |
| --- | --- |
| Progress log | Records finished work and the next step |
| Feature checklist | Sets out the scope of the project |
| Script reference | Points to any startup or initialization script the project needs |

After the initializer, two habits complete the cycle. Every subsequent session opens by reading the files, which restores the project state without another tour of the code base and without reasoning through settled decisions again. Every session also revises the progress log before it closes, noting what it completed and what is left, so that its successor starts from accurate information.

The memory tool runs client-side, so these files persist in storage that your application provides and manages.